Two plant engineers finish setup with different results. For one, the same work order shows matching times in both systems. The other can't find any event that two systems both recorded. The offset self-check in the Claude for Manufacturing plugin's `onboarding` skill, which tests declared timezones by comparing one event's timestamps across two systems, covers both cases. A skew of zero, or one within recording granularity, means the declared configuration is consistent with the data, and it is recorded as checked, with the date. When there is no shared event to test with, the configuration is declared but unverified. It is recorded as unverified and put on the gaps list.